**What the safety check sees when Claude works on screen**

Hannah, an event planner, has Claude Cowork fill in venue inquiry forms on websites while she handles phone calls. She picked the setting that lets Claude proceed without stopping at every click, and she is curious what the review of those clicks can look at. That setting is Auto mode ("Automatically approve"), in which an automated check reviews actions before they run. When Claude uses a browser or her computer in this mode, the check can see the latest screenshot, and Anthropic can keep a copy of that screenshot in its record of the check. The check can still miss risky actions. Hannah can change modes at any time from the mode selector in the chat box; "Manually approve" makes Claude pause and ask her for approval of actions.